Each property manager who uses a tenant-email drafting tool gets a line on the invoice called "AI surcharge," which the developer estimates from last month's traffic. The larger customers already have Claude organizations of their own and would prefer the usage to be charged there.

Claude Platform covers this with Linked billing, in beta on the Claude API. Customers pay for the Claude usage inside a product through their own Claude organization, so the developer no longer has to estimate a surcharge for them.

One piece of work comes first. No customer can link until the developer has set up the product as an OAuth app in the Claude Console. That setup happens once for the product, and every step of it requires the Admin role in the developer's Claude organization.